**Q: An email that looks like it's from Anthropic lists an "updated" client ID for the Azure encryption app. Should I switch to it?**

Don't use it. For Claude's customer-managed encryption keys (CMEK) on Azure Key Vault, never accept a client ID or application name that arrives by email or chat. Exactly one Anthropic identity is valid, a multitenant application:

- **Name:** `anthropic-cmek-client-us`
- **Client ID:** `8635ae1a-3e5d-44e8-a4ed-e0f614466f87`

To give that application a presence in your Microsoft Entra tenant, create its service principal from the Azure CLI or Cloud Shell:

```bash
az ad sp create --id 8635ae1a-3e5d-44e8-a4ed-e0f614466f87
```

The same name and client ID apply whether you use Claude Platform or Claude Enterprise.